**Three sizes are floating around: 1075×1520 original, 924×1307 uploaded, 924×1316 padded. Which do I divide Claude's coordinates by?**

*I figured the padded one, since Claude perceives that.*

Use 924×1307, the image you actually sent. After you pre-resize an image to fit the model's limits (here, the standard resolution tier's), Claude's pixel coordinates apply to that upload directly, so its width and height are the divisors for normalized values:

```python
x, y = 462, 653.5
print(x / 924, y / 1307)  # 0.5 0.5
```

Padding is empty space that Claude adds on the bottom and right edges, up to a multiple of 28 pixels. Dividing by 1316 gives about 0.497 for y. The original's dimensions are wrong too: 462 / 1075 is about 0.43.